**Q: So this is odd. I logged my Apple Watch out from the session list in my Claude account, and later it was signed in again without me doing anything. Did the logout fail?**

What you saw is expected behavior. An Apple Watch signs in to Claude again by itself when it's near your iPhone. Terminating the watch's session from the Active sessions list under Settings > Account therefore doesn't keep the watch signed out.

For most devices, a terminated session means you have to log in again to access the account. Claude for Apple Watch differs because it handles that sign-in on its own when your iPhone is nearby. The Claude Help Center has separate guidance on signing out of Claude for Apple Watch.